Halfway through a long job, a recipe-publishing site decides that all measurements should be metric. The developer's workaround is to paste "use grams and milliliters" at the top of every message sent to the editing agent from then on.

On Claude Managed Agents (beta), one `system.message` event replaces the repetition. It gives the agent privileged system-level context, and that context applies to the accompanying turn and to all subsequent turns. In Python:

```python
client.beta.sessions.events.send(
    session.id,
    events=[
        {
            "type": "system.message",
            "content": [
                {"type": "text", "text": "Write all measurements in metric units."},
            ],
        },
    ],
)
```

The event works only on models that support mid-conversation system messages. If the agent's primary model lacks that support, the API rejects the event with a `model_does_not_support_mid_conversation_system` validation error.